**My weather function raised a connection error in the middle of a Claude tool loop. Do I swallow it and send an empty result?**

Pass the error along. With the Claude Messages API, a client tool that fails while running is reported in a `user` message containing a `tool_result` block. Put the error text in `content` and set `"is_error": true`:

```json
{
  "role": "user",
  "content": [
    {
      "type": "tool_result",
      "tool_use_id": "toolu_01A09q90qw90lq917835lq9",
      "content": "ConnectionError: the weather service API is not available (HTTP 500)",
      "is_error": true
    }
  ]
}
```

The `tool_use_id` matches the `id` of the `tool_use` block that requested the call. The shape is the same as a successful result, with the error message in place of the tool's output and the flag added.